A chess-commentary service uses Claude to explain moves in amateur games. Its test runner keeps only grades, so when a case fails, the developer sends the same position again through a helper script to see what was said. The text she reads often looks fine.

She is reading a different sample from the one that was graded. In the `/claude-api hillclimb` flow, which improves an app by running an eval and studying its failures, a case's transcript and score must come from the same model call. Re-running the model to collect a transcript is ruled out.

The runner should save four things for every case in every run:

- the full transcript
- `model`
- `usage`
- the grade dict, which holds the case's grades

With those stored together, the commentary she reads is the commentary that earned the failing grade.